**Matching what happened to an MCP task status**

When a Model Context Protocol server runs a request as a task (a durable handle from the Tasks extension), each situation has its own status value. An operation still under way reports `working`. One that is paused until the client answers the entries in `inputRequests` reports `input_required`. A finished operation whose output sits in `result` is `completed`, while one that hit a JSON-RPC error, described in `error`, is `failed`. An operation that was cancelled shows `cancelled`, but servers do not always honor cancellation.